**Coming from other platforms, I expected a service account to be a bundle of credentials and access policy. Where does authorization sit for Claude API service accounts?**

It sits on whatever references the account, which means the workload identity federation rules. A Claude API service account, created through the beta endpoint `POST /v1/organizations/service_accounts`, is a pure identity: a name plus the organization it belongs to. The create request reflects that, since its body holds only `name`, an optional `description`, and an optional `organization_role` of `developer` or `admin`. The role still matters as a limit, because a token with the `org:admin` scope can do only what the service account's roles allow.